The docx skill's "30 days" to "60 days" example, printed in Anthropic's article on creating Skills for Claude, contrasts two ways of writing one tracked change. In Word XML, `<w:del>` marks deletions, `<w:ins>` marks insertions and `<w:r>` is a run of text. The bad version wraps the whole sentence in both tags. The good version deletes only "30", inserts only "60" and keeps the original runs for the unchanged text.

```python
# BAD - Replaces entire sentence
'<w:del><w:r><w:delText>The term is 30 days.</w:delText></w:r></w:del><w:ins><w:r><w:t>The term is 60 days.</w:t></w:r></w:ins>'

# GOOD - Only marks what changed, preserves original <w:r> for unchanged text
'<w:r w:rsidR="00AB12CD"><w:t>The term is </w:t></w:r><w:del><w:r><w:delText>30</w:delText></w:r></w:del><w:ins><w:r><w:t>60</w:t></w:r></w:ins><w:r w:rsidR="00AB12CD"><w:t> days.</w:t></w:r>'
```